HTTP `400` from the Plugins API does not always point to a flaw in the request. In a Claude Enterprise organization that encrypts plugin data with its own customer-managed encryption key, this status also signals that the key cannot be used at the moment. A client recognizes this case by reading the `error_code`, where two values cover an unavailable key: `cmek_key_network_blocked` and `cmek_key_disabled`. Both share status `400`, and both clear once the key is restored.